**Why Claude Desktop refuses a host whose key no longer matches**

When a host presents a key other than the recorded one, an SSH remote session that Claude Desktop connects with the OpenSSH client refuses that key. Editing the entry's `StrictHostKeyChecking` value won't change the result. A mismatched key escapes refusal only where some other SSH setting covering the host has switched that check off. For a host on a loopback address, one such setting is `NoHostAuthenticationForLocalhost yes`.